**Runbook wanted: expected an EFS status, got `null`**

*What sequence should our support engineers follow when `programs.efs` is empty for a customer we believe is eligible?*

`programs.efs` holds the customer's Enterprise Frontier Safeguards (EFS) status. Work in this order:

1. Fetch the individual user profile again with no beta whose name begins with `user-profiles-`, since some of them drop `programs`.
2. Fetch it with the `platform-efs-attestation-2026-11-05` beta and check `policy_attestations` for the eligibility mark.
3. If there's no mark and you found the customer eligible, mark them. Never mark a user profile that stands for your whole application.
4. If a marked customer still shows `null`, ask your Anthropic account team.

A customer who applies to Anthropic directly has no mark, so only step 1 applies to them.